**Q: Can a hook in my own settings still swap out the plan when a Claude Code cloud scheduled task leaves plan mode?**

Not since Claude Code 2.1.323. That release changed cloud scheduled tasks so that a `PostToolUse` hook from your own settings can no longer replace the plan in the result of `ExitPlanMode`. The change is stated for that combination: a scheduled task running in the cloud, a hook of the `PostToolUse` type, defined in the user's own settings, and the plan carried in `ExitPlanMode`'s result. If your setup depended on such a hook substituting its own plan in a cloud scheduled task, it can't do so from 2.1.323.